Detailed guidance on generating research ideas is in `01-intuition-pumps.md`, on risk identification in `02-risk-assessment.md`, on success metrics in `03-optimization-function.md` and on parameter fixation in `04-parameter-strategy.md`. Decision tree navigation is covered by `05-decision-tree.md`, adversity response by `06-adversity-planning.md`, problem inversion strategies by `07-problem-inversion.md`, integration and synthesis by `08-integration-synthesis.md` and the complete workflow by `09-meta-framework.md`. These nine files, one per skill, make up the `references/` folder of the scientific-problem-selection skill in Anthropic's Bio-Research plugin.